Suppose you choose Opus 5.5 in Claude Code on Amazon Bedrock and the session returns to Opus 4.8, with `API error: 403 ...` printed underneath. Claude Code tried a test request for your choice, and the cloud provider turned it down. An LLM gateway can refuse in the same way. The notice for this situation begins with `Switched back to`. Getting onto the model you wanted takes two steps: clear the error shown at the end of the notice, then reselect the model or pass your provider's ID for it to `/model`.